Unit sizes, gate codes and late fees are all documented in the prompt for a self-storage company's chat assistant, but nothing in it shows what a good reply looks like. The developer has been adding adjectives such as "warm" and "brief" and is unsure they are enough.

Anthropic's customer support agent guide for Claude adds another ingredient after the static content, meaning the fixed company and product text: at least 4–5 sample "good" interactions. Their purpose is to guide Claude's responses, so each one should be representative of the ideal customer interaction.

The storage developer therefore writes four or five short dialogues, or more, between a renter and the assistant, each answered the way the company's best staff member would answer. The guide's Python example for the fictional Acme Insurance, which runs on Claude Opus 5.6, keeps five such dialogues in a string named `EXAMPLES`.